**Keeping auto mode in scripts and CI pipelines**

Scripts and continuous integration (CI) jobs that rely on auto mode need updating before February 16, 2027, when client-side safety checks stop working and server-side checks become required. Anthropic's notice of December 18, 2026 says to update Claude Code in every place where `claude -p` is run. For code built on Anthropic's SDK, the versions differ by language: Python projects need Agent SDK 0.2.192 or later, while TypeScript projects need Agent SDK 0.3.345 or later.